Bringing Zoom video sessions into a game engine, with a scene-driven user experience, is the job of a wrapper called the Unity Video SDK (guide: `unity/SKILL.md`). Building a native desktop app that has custom session windows is the job of the macOS Video SDK (guide: `macos/SKILL.md`). Both descriptions are given by the Zoom plugin for Claude in the anthropics/knowledge-work-plugins repository, in its Zoom Video SDK reference skill, `build-zoom-video-sdk-app`.